A Claude Tag agent is the identity that a subject in a federated access identity token refers to. A new channel gets its own agent, and therefore its own subject, except in cases such as a public channel shared across workspaces in an Enterprise Grid. Every group DM gets its own agent as well. The same holds for each direct message from a member who has no Claude account.